The 5-minute cache in Claude prompt caching saves money after one cache read, and the 1-hour cache after two. A read is a later request retrieving stored prompt content, and its price depends on the model. Take one million tokens on Claude Sonnet 5.5. Sending them twice uncached costs $4, while a 5-minute write ($2.50) plus one read ($0.10) costs $2.60. A 1-hour write ($4) plus one read costs $4.10, slightly more than uncached, but with two reads it costs $4.20 against $6.